Prompt caches on Claude Platform belong to one model each. When a refused request is retried on a fallback model (a different model that takes over the request), the retry writes the conversation to that fallback model's cache. Fallback credit changes the billing for this step: the part of the conversation that was already cached is billed at the cache read price instead. Server-side and client-side fallback apply the credit automatically, and a retry written by the developer has to send the token from the refusal.